For a school library's homework helper, a volunteer programmer wants to show students a list of links under each answer from Claude. So far he has pulled addresses out of the answer text with a regular expression, which misses some and gives him no headlines.

The beta Claude Messages API already returns this data in structured form when Claude uses the web search tool. A successful `web_search_tool_result` content block holds an array of `web_search_result` blocks, one per hit. Each has four data fields: `url` (string), `title` (string), `encrypted_content` (string) and `page_age` (string or null). He can build the links from `title` and `url`, and must allow for `page_age` being null. In JavaScript, with `block` as the parsed `web_search_tool_result` whose `content` is an array:

```javascript
const links = block.content.map((r) => ({
  title: r.title,
  url: r.url,
  age: r.page_age ?? "unknown",
}));
```